**Manual extended thinking is removed on Claude Sonnet 5**

Manual extended thinking is the Claude API configuration that enables thinking with an explicit token budget:

```text
thinking: {type: "enabled", budget_tokens: N}
```

Claude Sonnet 5 does not support it, and a request that uses it returns a 400 error. The configuration was deprecated on Claude Sonnet 4.6 and has now been removed. Its replacement is adaptive thinking combined with the effort parameter, which tunes intelligence against token spend.